Because its design files are huge, a furniture hardware manufacturer keeps its agent's sandbox on factory servers. A homegrown tool asks the lead machinist before a design goes to the cutting machines, and the job starts when that tool's answer comes back positive.

This setup is a self-hosted sandbox in Claude Managed Agents (beta, header `managed-agents-2026-04-01`), used with async tools, through which the agent calls tools from scripts. In a self-hosted sandbox, any code that can use the worker's credential can send a custom tool's result. A positive answer therefore cannot show that the machinist approved anything. In any environment, a script can also send the result if one of its calls can use a credential that the API accepts for `user.custom_tool_result`.

The fix sits in the manufacturer's code that starts the job. It checks an approval record filled from the machinist and takes the job's values from the company's own records.